**Is `result.error.error.type` a typo?**

*A teammate's Ruby code for Claude API Message Batches logs `result.error.error.type`. The doubled `error` looks like a copy-paste slip, and I was about to shorten it. Should I?*

Leave it as it is. For a batch result whose `type` is `:errored`, the Claude Ruby SDK nests the error type two levels down, and `result.error.error.type` is the field to read. It belongs in the branch that handles errored entries:

```ruby
client.messages.batches.results_streaming(batch.id).each do |entry|
  result = entry.result
  next unless result.type == :errored
  puts "[#{entry.custom_id}] #{result.error.error.type}"
end
```

Logging `entry.custom_id` next to the error type shows which request failed, which matters because results arrive in any order.